**Working at practice level with no matter active (product-legal plugin)**

A user of Anthropic's claude-for-legal product-legal plugin can stop working inside a specific client engagement, or matter, and use practice-level context alone. Claude makes that change by writing `none — practice-level context only` as the value of `Active matter:` in the practice-level CLAUDE.md, the file holding the practice profile, and it confirms the change with the user. The matter-workspace skill assigns this job to its `none` subcommand:

```
/product-legal:matter-workspace none
```